**Telling a failed async stream from a finished one in the Anthropic Java SDK**

Code that streams a Claude API response asynchronously often needs to know how the stream ended. In the Anthropic Java SDK, that outcome arrives as an `Optional<Throwable>`: `error.isPresent()` is true after a failure, and the value is empty when the chunks simply ran out. The callback is `onComplete`, paired with `onNext` for each `RawMessageStreamEvent`. Both belong to an `AsyncStreamResponse.Handler` given to `subscribe()`. Here `client` is an `AnthropicClient` and `params` holds the `MessageCreateParams`.

```java
client.async().messages().createStreaming(params).subscribe(new AsyncStreamResponse.Handler<>() {
    @Override
    public void onNext(RawMessageStreamEvent chunk) {
        System.out.println(chunk);
    }

    @Override
    public void onComplete(Optional<Throwable> error) {
        if (error.isPresent()) {
            throw new RuntimeException(error.get());
        }
        System.out.println("No more chunks!");
    }
});
```